The Slideworks plugin, according to its Claude marketplace listing, does three things when it produces a PowerPoint deck. It browses the reference slides and core layouts in Slideworks' curated library, and it does this for each slide. It renders the deck on the Slideworks master. It then inserts the deck once.